**Q: A teammate told me that in Zoom's React hooks, muting and stopping audio are two different controls. Is she right, or is it one switch?**

She's right. The `useAudioState()` hook in `@zoom/videosdk-react` handles muting and audio capture separately, with three values for each. For mute it returns `isAudioMuted`, `toggleMute` and `setMute`. For starting and stopping audio capture it returns `isCapturingAudio`, `toggleCapture` and `setCapture`. The React Hooks reference in the Zoom plugin for Claude gives each control its own button:

```tsx
const {
  isAudioMuted,
  isCapturingAudio,
  toggleMute,
  toggleCapture,
  setMute,
  setCapture
} = useAudioState();

<button onClick={toggleMute}>
  {isAudioMuted ? 'Unmute' : 'Mute'}
</button>

<button onClick={toggleCapture}>
  {isCapturingAudio ? 'Stop Audio' : 'Start Audio'}
</button>
```